**Packaging one skill, several skills, or flat commands**

A Claude Code plugin that consists of just one skill can place `SKILL.md` directly at its root; provided it has neither a `skills/` directory nor a `skills` key, Claude Code loads it as a single skill. With several skills, each gets a named folder containing its own `SKILL.md`. Flat Markdown command files have a default home too, the `commands/` directory. For a new plugin, though, the preferred location is the one holding those `<name>/SKILL.md` folders: `skills/`.